**Q: Our MCP client lists lots of third-party servers and they all look alike. Is there any standard way for a server to supply a logo or a docs link?**

Yes. The Model Context Protocol proposal SEP-973 (created 2025-07-15, status Final) adds two optional fields to the `Implementation` schema, the object that describes an MCP implementation. The first, `icons`, carries a list of images that your client can display so that users recognize a third-party implementation by sight. The second, `websiteUrl`, lets the client link directly to that implementation's documentation. Neither field is required, so some servers may send one, both or neither. SEP-973 records the design as accepted, and later changes would appear in the current MCP specification and its changelog.